**Q: Just confirming: `/revise-claude-md` is supposed to check with me before touching my files, and I can approve one file but not another?**

Yes on both counts. The final step of the `/revise-claude-md` command in the claude-md-management plugin, from Anthropic's claude-plugins-official repository, is titled "Apply with Approval". Its instruction to Claude reads: "Ask if the user wants to apply the changes. Only edit files they approve."

Suppose Claude proposes additions to both `CLAUDE.md`, the team-shared file checked into git, and `.claude.local.md`, the personal gitignored file. If you approve only `.claude.local.md`, the command directs Claude to edit that file and leave `CLAUDE.md` unchanged. The question comes after Claude has shown you the proposed changes.